**Two workers picked up the same refusal. Can both redeem the token?**

*Our queue occasionally delivers a task twice. The conversations are message threads on the Claude API, and I thought a token stayed good for its whole 5 minutes.*

The 5 minutes is only the expiry limit. A fallback credit token that comes from a message thread works once. After one worker redeems it, the other worker's attempt gets a 400 `invalid_request_error`:

```text
fallback_credit_token: has already been redeemed; retry without it
```

If the second worker still needs to make its call, it has to send the request without the token. Fallback credit is a beta feature, enabled with `fallback-credit-2026-07-01`, that saves you from paying to cache a conversation twice when you retry a refused request on another model.